**Who prepares agendas and takes notes in an MCP group**

Drafting an agenda, writing up meeting notes and facilitating a discussion are not meant to fall on a group's leadership alone in the Model Context Protocol (MCP) community. A Lead is expected to bring in Participants (active contributors to discussions) and WG Members (a group-specific tier for sustained contributors) to help with such operational work. This expectation appears among the meeting requirements of SEP-2149, "MCP Group Governance and Charter Template," a Specification Enhancement Proposal that was created 2025-01-15 and has reached Final status.